**Q: I administer Claude Code on Microsoft Foundry. We enforce an `availableModels` list containing `sonnet`, with no Opus. Does it need editing for the Sonnet 4.5 retirement?**

Yes, if your users run a Claude Code version before v2.1.332. On those versions, the `sonnet` alias resolves to Sonnet 4.5 on Microsoft Foundry and on Google Cloud's Agent Platform. That model has retired on both platforms, and requests to it fail.

`availableModels` is the allowlist of models users can select. When an enforced list has `sonnet` and no Opus, remove `sonnet` and put the newer model's ID in its place. This edit accompanies the main fix for those versions, which is setting `ANTHROPIC_DEFAULT_SONNET_MODEL` to a newer model such as `claude-sonnet-5` (on Foundry, its deployment name) and setting `ANTHROPIC_DEFAULT_OPUS_MODEL` too.